**Agent observability on the Claude Platform**

Agent observability on the Claude Platform is a capability that Anthropic announced on October 14, 2026. It consists of OpenTelemetry traces, often shortened to OTel traces, produced by three parts of the platform: Claude Managed Agents, the Messages API, and Anthropic SDKs. Developers send these traces to an OTel tool and use them to follow each step that their agents take. The feature was in public beta when it was announced.